The way to be certain Claude notices a message in a Slack channel is to include the mention `@Claude`, which guarantees pickup. Channels are one of three places to write to it, alongside threads and direct messages, and the reply arrives wherever the message was written. All of this interaction happens inside Slack through Claude Tag, offered on Team and Enterprise plans.